**Is 70% enough to pass the AI Fluency for students quiz?**

I assumed the pass mark on the final quiz for AI Fluency for students on Claude Academy was 70%, like a lot of online courses I've done. Is that right?

**Answer:** No, the bar is higher than that. To pass the final quiz of the Claude Academy course "AI Fluency for students", you need a score of 80% or higher, so a result of 70% falls short. Exactly 80% does count as a pass. The quiz has 8 questions, which leaves little room for mistakes. The pass mark also matters for the credential, since the course's completion badge is added to your account once you pass the quiz.